On Friday afternoon a theater's engineers added a "swap seats" tool to the MCP server behind their ticketing bot. Patrons who were already chatting began hitting a "bound to a different conversation" 400 error, although nobody had touched the bot's own code.

The bot runs on Claude Opus 5.6. Whenever a thinking block from an earlier turn is sent back, the API confirms that the system prompt, tools, and messages before it are the same as they were. A change in an MCP server's tool list can fail that check, and by default the Messages API responds with this error on Claude Opus 5.6. The same caution governs migration work: when a fix made for Claude Opus 5.6 alters the system prompt or the tools, apply it in new conversations instead of ones already under way.